Dx Reporting, a DevExpress XtraReports plugin in the Claude marketplace, describes its scope in six areas. According to its listing, it covers runtime report creation, integration of report viewers and designers on the web and on the desktop, safe edits to `*.Designer.cs` files, report storage, customization, and export. For export, the listing names PDF, XLSX and DOCX, and it adds "and more" after those three formats.